**How the k12-teacher-skills Rubrics Differ by Subject**

The rubrics in Anthropic's k12-teacher-skills repository, developed with Learning Commons to score AI-generated classroom materials, do not hold every lesson to one instructional model. They branch by subject, and discipline-specific instructional models are one of the commitments threaded through the Pedagogy (P) criteria.

| Subject | Lesson-plan rubric file | What the rubric emphasizes |
| --- | --- | --- |
| Math | `math.csv` | Measures full standards coverage and student discourse |
| ELA | `ela.csv` | Grounded in the science of reading; looks for any unsupported practices that should be removed from lessons |
| Science | `science.csv` | Requires inquiry, writing and quantitative reasoning |
| Social studies | `social_studies.csv` | Focuses on sourcing and argumentation |

ELA is described partly in terms of what a lesson should lose, since its rubrics search for unsupported practices to take out. The other three subjects are described by what a lesson should contain.

These differences sit inside a common definition of the Pedagogy bucket, which judges whether an output shows sound instructional design. Its scope takes in alignment to standards, connections to prerequisite and later learning, the choice of instructional model, structures for discourse, attention to where students struggle, and choices about visuals and representations. According to the evals README, these are the criteria most directly grounded in curriculum research and learning science.

Curriculum coherence is another commitment in the P criteria. The skills should help teachers work within the curriculum they have adopted. When a teacher uses a high-quality instructional material (HQIM), the generated output should be coherent with the design logic of that curriculum.

For lesson plans, a scorer applies `shared.csv` first and then adds the subject file, so a 7th grade ELA lesson is scored against `shared.csv` and `ela.csv`.